**Why some GitHub access is missing from a Claude Tag Bundle read**

Reading a Claude Tag Bundle's GitHub access does not necessarily show all of it. If the access covers a personal account's repositories, or if Claude's GitHub App is unable to use it at present, the read does not return it. What does come back is the set of repositories, identified by current name, where the Bundle lets Claude write or only read. The beta API endpoint that performs this read is Get Bundle Repositories:

```
GET /v1/organizations/claude_tag/bundles/{bundle_id}/repositories
```